Installation has finished on a technical writer's machine, and he asks what to do next: where to watch his character, and which file is his to change. He is taking part in Agent Battle, the anthropics/cwc-workshops exercise in which a Claude Managed Agent steers a local Minecraft bot.

The `/cwc-setup` Claude Code command lists what Claude should tell a participant once setup succeeds. To see through the bot's camera, he opens `http://localhost:8088/view` in a browser. To configure the agent, he opens `my_agent.py` and finds the `AGENT = dict(...)` block, which is the part participants edit. The editing falls to him, since the command forbids Claude from changing that file. Should something break later, he can type `/cwc-fix`, and Claude is told to mention that it is standing by for this.